**How a question travels through the Claude and MongoDB RAG pipeline**

When someone types a question into the chatbot built in the Claude Cookbook's MongoDB RAG tutorial (Python, March 2024), three services act in turn. VoyageAI's embedding model turns the query string into a vector. MongoDB uses that vector to search the knowledge base and return relevant records, which become additional context. Finally, both pieces, the original question and the gathered context, go to Anthropic's Claude for an answer. The Claude model that fills this last role is `claude-opus-5-5`.